**Worked Example: A SQL Request in Learn with Coursera**

Suppose a product manager has the Learn with Coursera plugin from the Claude plugin marketplace and has enabled the Coursera connector, which the plugin requires for catalog search and content delivery. The manager types one of the example prompts from the plugin's listing: "Teach me SQL for product management." That sentence expresses a learning goal, and the plugin activates automatically on detecting one. Its three steps then follow.

**Step one: diagnosis.** Three quick questions establish the need. One concerns the topic and how it applies to the user's role, which here means SQL in product management work. Another concerns familiarity, on a scale from "brand new" to "solid, want more"; in this example the manager answers "brand new." The last concerns the learning format that the manager prefers.

**Step two: search and delivery.** The plugin searches Coursera's catalog in real time and delivers content that matches those answers.

**Step three: Path Finder.** This closing step reviews course curricula and validates fit for the user's role, in this case product management. It then recommends a concrete next step. The recommendation comes with ratings, key topics, and a reason the course fits the manager's specific situation.

The same sequence of diagnosis, delivery and Path Finder applies to other goals stated in natural language. The listing also offers "I want to get better at negotiation" and "Help me prepare for a cloud certification" as prompts to try.